# Worked example: a report on who joined, who left and which groups get seats

An administrator wants a membership summary built from the Claude Compliance API. The request filters the activity feed to three types:

```
GET /v1/compliance/activities?activity_types[]=org_user_invite_accepted&activity_types[]=org_user_deleted&activity_types[]=org_sso_seat_tier_mappings_updated
```

The Python function below turns each activity in the response's `data` array into report lines.

```python
def lines(a):
    if a.get("type") == "org_user_invite_accepted":
        return ["Invite accepted"]
    if a.get("type") == "org_user_deleted":
        who = a.get("deleted_user_email") or a.get("deleted_user_id")
        return [f"Removed: {who}"]
    if a.get("type") == "org_sso_seat_tier_mappings_updated":
        return [
            f'{m["idp_group_name"]}: {m.get("seat_tier") or "no seat"}'
            for m in a.get("current_mappings") or []
        ]
    return []
```

The first branch handles arrivals: `org_user_invite_accepted` is recorded when an organization user invite is accepted.

The second handles departures. `org_user_deleted` means a user was removed from the organization. The email address in `deleted_user_email` is supplied only when known, so the code falls back to `deleted_user_id`, the member's tagged ID, which looks like "user_01HX...".

The third prints the single sign-on (SSO) seat tier mappings as they stand after an update. `current_mappings` may be missing or null, which explains the `or []`. Each entry pairs `idp_group_name`, the identity provider group's name, with `seat_tier`, the tier given to that group's members. A null `seat_tier` marks a mapping that assigns no seat. The earlier state, if the report needs it, is in `previous_mappings`, which is likewise optional and nullable.

The report is complete only after paging until `has_more` is `false`, because a page can hold fewer than `limit` activities while more remain.